**Platforms offering Resumable Messages refusal handoff**

Resumable Messages refusal handoff, in which another model takes over a turn that Claude refused, is in beta on each of these platforms:

- Claude API
- Claude Platform on AWS
- Amazon Bedrock (not in AWS GovCloud)
- Amazon Bedrock bedrock-runtime (InvokeModel only, not Converse; not in AWS GovCloud)
- Claude Models on Google Cloud, Anthropic managed
- Claude Models on Google Cloud, Google managed
- Microsoft Foundry